A program director at a large bank has piloted AI with one desk and now has to extend it to every division. His own staff cannot train that many people, and he asks who would help with a rollout of this size.

Customers deploying Claude for Financial Services, Anthropic's package for banks, insurers, asset and wealth managers, and fintech firms, get three kinds of support. The first is a dedicated financial services solutions team. The second is tailored onboarding and training, which speaks to his staffing gap.

The third is consulting partners for enterprise-wide rollouts, such as Accenture, Deloitte, KPMG, PwC, and Slalom. Implementation support is part of the package, alongside Claude's models, apps, and financial data plugins, so the director can count on it when he plans the expansion.